**Q: Total beginner here. What has to be installed and imported before I can try sending Claude a batch of messages from Python?**

Very little. The Claude Cookbook's batch processing tutorial (published October 8, 2024) prepares for the Message Batches API, which processes many Messages requests asynchronously, in two steps. First it installs Anthropic's Python SDK:

```
pip install anthropic
```

Next come two imports, a client, and a constant holding the model name:

```python
import time
import anthropic

client = anthropic.Anthropic()
MODEL_NAME = "claude-sonnet-5-5"
```

The `anthropic` package supplies the client whose beta methods under `client.beta.messages.batches` submit and check batches. The `time` module is there for `time.sleep`, which pauses between status checks. `MODEL_NAME` gets reused as the `model` value of every request in the batch.